Comparing models, browsing features, reading client SDK references and reviewing authentication options are all worthwhile on Claude Platform, yet none of them is the suggested step immediately after a first successful Claude API call. They are meant for a developer who is already at ease with the basics. The step that precedes them is the one that pays off in any Claude integration, whatever it is built for: learning the Messages API patterns, which include stop reasons, system prompts and multi-turn conversations.